Step 2.6 of the Clinical Trial Initialization Skill in Anthropic's anthropics/healthcare repository covers optional discovery questions, which are extra clarifying questions about the device or drug being studied. They are conditional. Claude is to ask them only if the initial information is unclear, ambiguous or missing critical details needed for protocol development. The instruction for the opposite case is explicit: "Do NOT ask these questions if the user has already provided clear, complete information."